**`cut` and `tr` in the MCP tunnel CA fingerprint command**

`cut` and `tr` tidy the output of `openssl x509` when you print the SHA-256 fingerprint of a certificate authority (CA) for a Claude Enterprise MCP tunnel:

```bash
openssl x509 -in ca.crt -noout -fingerprint -sha256 | cut -d= -f2 | tr -d : | tr A-F a-f
```

`cut -d= -f2` drops the label before the equals sign, `tr -d :` removes the colons, and `tr A-F a-f` lowercases the hex digits. Run the line from the directory that holds `ca.crt`. CA replacement calls for a terminal with OpenSSL 3.